An overnight catalog-cleanup job for a furniture shop hangs until someone kills it. The agent runs in a sandbox on the shop's own server, and the client loop keeps waiting on a pause that offers nothing to answer.

With self-hosted sandboxes in Claude Managed Agents, a loop that always continues on a `session.status_idle` event with `stop_reason.type` `requires_action` can wait forever. When no `agent.tool_use` or `agent.mcp_tool_use` evaluated as `ask`, and no `agent.custom_tool_use`, is pending, the worker has failed its claimed work item, typically through a memory-store mount error logged only on the worker host.

Recovery takes three steps. The client surfaces the failure, someone fixes the worker host, and the client then sends `user.interrupt` to re-queue the work. In the TypeScript SDK (beta namespace), the last step is:

```ts
await client.beta.sessions.events.send(session.id, {
  events: [{ type: 'user.interrupt' }],
})
```